Some applications need two things at once: AI reasoning and access to current information. Claude relying only on its training data behaves as a static knowledge base, so it lacks the second. To become a dynamic assistant that works with live data and external systems, Claude needs a structured way to ask for and receive fresh information, and the feature that provides it is tool use.